Data Hygiene is a core question in the data-context-extractor skill of Anthropic's Data Analyst plugin (anthropics/knowledge-work-plugins). Claude is told to ask, "What should ALWAYS be filtered out of queries? (test data, fraud, internal users, etc.)" It listens for standard WHERE clauses to include every time, for flag columns that signal exclusions such as `is_test`, `is_internal` and `is_fraud`, and for specific values to exclude such as `status = 'deleted'`.